"Would my idea have survived trading costs?" asks Mei, a retired statistics teacher who follows crypto perpetual futures (perps) on Hyperliquid. She can explain her rule in a paragraph, and she distrusts any test that ignores what trading costs.

The Keel plugin in the Claude marketplace addresses that question. According to its listing, after Mei connects Keel to Claude and describes her strategy, Claude does three things. It builds the strategy from Keel's strategy components. It backtests the strategy, meaning it runs the rules over past data, on real Hyperliquid history with fees and slippage included. Then it explains the results.

Slippage is the gap between an expected price and the price at which a trade fills, so both of those costs enter the test. Keel's listing adds a limit that Mei should keep in mind: backtest results do not predict future returns.